**Will Managed Agents onboarding stop me for a key every time I add an integration?**

*My agent touches GitHub, Slack and Linear. I'm dreading three separate interruptions.*

No. Claude Managed Agents onboarding splits credential handling into two moments. During agent configuration, each credential is flagged as soon as the design makes it relevant. When an MCP server is suggested for one of your third-party services, you're told what it implies, along the lines of "Linear MCP -> you'll need a Linear API token at kickoff". Nothing is handed over at that point.

Collection happens only once, at session setup, the step that prepares a run of the agent. Since every credential was named earlier, that step is meant to be a formality with no surprises.